The AdisInsight connector, according to its listing in the Claude marketplace, gives Claude real-time access to "the world's most comprehensive pharmaceutical drug and clinical trial intelligence database." That superlative is the listing's own description of the database. The same listing names Springer Nature as the company that powers it and presents the database as covering drug pipelines, clinical trials and detailed drug profiles.